**Q: Ops wants a log line every time an agent tool fails in our C# service, and I want Claude to get a tidy message. Is there an event on the runner for that?**

There is no such event. The tool runner in the Claude C# SDK (beta), which executes tools when Claude calls them, offers no hook for inspecting a result before it goes out. Do both jobs inside the tool's `Run` delegate: catch the failure, log it, and throw `BetaToolError` with the wording you want. The runner turns that into a `tool_result` with `is_error: true` and your content.

```csharp
Run = async (toolUse, cancellationToken) =>
{
    try
    {
        return await CallExternalWeatherService(
            toolUse.Input["location"].GetString()!,
            cancellationToken
        );
    }
    catch (HttpRequestException ex)
    {
        // Write your log entry here, before Claude sees the failure.
        throw new BetaToolError($"Weather service unavailable: {ex.Message}");
    }
},
```

`CallExternalWeatherService` stands for your own HTTP call.